MCP server names passed to the MCP connector face a narrower set of accepted values on Claude Sonnet 5.6. Some names that Claude Sonnet 5.5 allows now bring a 400 error; `localhost:8080` is one, and its colon is the reason. A short name built only from ASCII letters, digits, hyphens, and underscores can stay as it is. Every other name should be tested, and the server renamed if the Claude API rejects it.